Two screenshots of the same repository list came out in different orders, and the developer of a hospital-cafeteria ordering app wondered whether her script was missing a page of results. She was checking which code Claude can touch from Slack.

Get Bundle Repositories, in the Claude Tag API (beta, Claude Enterprise organizations only, header `experimental-claude-tag-2026-10-21`), removes both doubts. A Bundle is attached to Slack channels or workspaces and grants Claude access. One call returns both of its lists in full, because there is no pagination: `repositories` for write access and `read_only_repositories` for read-only access. Each list arrives sorted by Unicode code point with case ignored, so any different order came from her own code. She should also expect no overlap between the two: a repository that has write access shows up only under `repositories`.